Application code that calls the Claude API through the Anthropic SDK gets its result once, after the final attempt. Before then, each attempt, automatic retries included, makes a full round trip. With two hooks named A and B in place, the request meets A first and B second before it reaches the HTTP client. The response retraces that path in reverse, passing B, then A, and arriving at the SDK. The hooks that requests and responses travel through in this way are the SDK's middleware.